Saving money by turning down effort can backfire when a smaller Claude model depends on a stronger one for guidance. In SWE-bench Pro measurements on earlier models, a pairing that used to ask for advice on most tasks asked on only a few once effort dropped, and the executor by itself at default effort then outscored it. If calls to the advisor tool (beta) fall off sharply after such a change, put the executor's effort setting back.